Qdrant Skills is Qdrant's plugin of agent skills for Qdrant vector search, listed in the Claude plugin marketplace. SDK usage is one of the topics it covers, and that coverage extends across six languages and platforms. They are Python, TypeScript, Rust, Go, .NET and Java, in the order that the marketplace listing gives them.